The Monte Carlo MCP (Model Context Protocol) server in the Claude marketplace has four tools for creating monitors on a data & AI observability platform:

```
createValidationMonitorMac
createMetricMonitorMac
createComparisonMonitorMac
createCustomSqlMonitorMac
```

Their names refer to validation, metric, comparison and custom SQL monitors. Alongside them the server lists `getMonitors` and `getAudiences`. Creating monitors is one of the capabilities that the marketplace listing gives for the server.